`disableCommandPluginSources`, the managed-only Claude Code setting that blocks the `command` plugin source, has a second effect. Whenever it blocks command sources, which install a plugin by running a marketplace-declared command on the user's machine, it also blocks a marketplace's `headersHelper` command. The exception is a marketplace that managed settings declare. The key itself requires Claude Code v2.1.229 or later, while blocking `headersHelper` requires v2.1.238 or later.